**Decision guide: Anthropic managed or Google managed Claude on Google Cloud**

Your Google Cloud project can use Claude in two forms. In Claude Models on Google Cloud (Anthropic managed), the Claude API is operated by Anthropic. In Claude Models on Google Cloud (Google managed), the models are operated by Google as part of Google Cloud's Agent Platform. These questions help separate them.

**Do you want the Claude API's request format?** The Anthropic managed offering keeps it. You call `/v1/{endpoint}` paths, name the `model` in the request body, and send an `anthropic-version` header. On the Google managed offering you call Agent Platform prediction endpoints, where the URL holds `model` and the body holds `anthropic_version`.

**Do you need to pick a multi-region or regional endpoint?** The Google managed offering has global, multi-region, and regional endpoints. The Anthropic managed offering uses the location `global`.

**Who should manage your rate limits?** On the Anthropic managed offering that party is Anthropic. On the Google managed offering it is Google Cloud.

**Does the offering support the features you depend on?** Check each feature individually. Find the feature's page through the Features overview in the Claude Platform documentation and read its **Availability** section, which names every offering that supports the feature. Each of the two Google Cloud offerings also has a feature support section on its own page.

**Are you coming from Anthropic's own host?** An application that calls `api.anthropic.com` with an API key is on neither offering today. A documented path exists for moving such calls from an existing Anthropic organization to the Anthropic managed offering.